"We told it in the prompt not to delegate much, so costs are covered," a contractor assures Dana, who manages a TypeScript Claude Agent SDK service running Claude Opus 5.

Wording alone doesn't cover it. A delegation instruction, whether it is the line from the `claude_code` preset or the one from the Opus 5 prompting guide, only steers Claude. Dana should set the limits on subagents (separate agent instances that Claude spawns) as well, because Claude Code enforces them however Claude decides to delegate.

```typescript
options: {
  allowedTools: ["Read", "Grep", "Glob", "Agent"],
  env: {
    ...process.env,
    CLAUDE_CODE_MAX_SUBAGENT_SPAWN_DEPTH: "1",
    CLAUDE_CODE_MAX_CONCURRENT_SUBAGENTS: "5",
  },
  maxBudgetUsd: 5,
}
```

These options cap nesting depth, concurrent subagents and spend. In TypeScript, `env` replaces the subprocess environment, so spreading `process.env` keeps variables like `PATH`. The behavior holds from TypeScript SDK v0.3.219 and Python SDK v0.2.127, which bundle Claude Code v2.1.219 or later; on earlier releases, upgrade before relying on the limits.